**Matching a removal response to its delete request**

The prefixes `svac_` and `wrkspc_` tell apart the two tagged IDs that the Claude API reports for a service account's removal from a workspace. An ID shaped like `svac_...` identifies the service account, while one shaped like `wrkspc_...` identifies the workspace, and each is the value the delete request named.

```
service_account_id: string
workspace_id: string
```

These two fields, holding the `svac_...` and `wrkspc_...` IDs respectively, belong to the `ServiceAccountRemoveResponse` object.